**Q: I picked Hosted on Azure for Claude in Microsoft Foundry, thinking it comes with zero data retention while Hosted on Anthropic doesn't. Did I get that wrong?**

Yes. The hosting option doesn't decide it. Legacy zero data retention (Legacy ZDR) is available to eligible customers under both Hosted on Azure and Hosted on Anthropic, and under both it starts out off. It applies only once Anthropic has enabled it for your Azure subscription.

To get it, you make a request through your Anthropic account team or your Microsoft seller, and the request is subject to Anthropic's approval. Once it's enabled, Legacy ZDR covers the features that Anthropic's feature eligibility table marks as eligible, with documented exclusions.